**Data that falls outside Legacy ZDR and HIPAA arrangements**

Not all data that Anthropic holds is described by legacy zero data retention (Legacy ZDR) or the HIPAA arrangement. Several retention models exist apart from them. One of these has rules that vary by the kind of data, including a 6-year period for the Activity Feed. It applies to data accessible through the Compliance API, which follows a retention model of its own.